**OpenTelemetry export**

OpenTelemetry export is a Claude Platform feature, launched in beta on October 14, 2026, for tracing Messages API requests and Claude Managed Agents sessions in your own observability platform. Spans, the records that make up a trace, can come from two places. The Claude SDK emits them in Python, TypeScript, C#, Go, Java, PHP, and Ruby. The API also provides them once you add an OpenTelemetry destination in the Claude Console.